A sales systems administrator at an education company has been asked which tools an AI research assistant would need to reach in order to study accounts overnight. Anthropic's business development team offers one working list. According to rep John Albert's August 7, 2026 article, the team's overnight prospecting skill has Claude connect to Salesforce, sales tools like Apollo and Common Room, Gong, and the company's data warehouse. Claude performs deep research and then validates it against two things the team has curated: its outbound guidance and its ideal customer profile (ICP) criteria. Albert says these pieces add context that helps Claude work more like a business development rep at Anthropic. The result each morning is a brief, a score, and an outbound play per account.